**Why a subagent's live text is missing from the session stream**

On a Claude Managed Agents team, the session-level stream shows the coordinator's text as it is generated, yet a subagent that runs for two minutes produces no such live text there. The cause is that a connection previews just one thread, and the session-level connection reads the primary thread. A subagent works in a child thread, which has a stream of its own. To see its previews, connect with the `managed-agents-2026-04-01` beta header to:

```
GET /v1/sessions/{session_id}/threads/{thread_id}/stream
```